**Export endpoints of the Zoom Whiteboard API**

The Export tag of the Zoom Whiteboard API holds three task-based operations, as listed in the Whiteboard reference of the Zoom plugin for Claude. The first creates a whiteboard export. The other two identify the export by the `{taskId}` path parameter: one gets the export generation status, and the other downloads the export.

```
POST /whiteboards/export                        Create whiteboard export
GET  /whiteboards/export/task/{taskId}/status   Get whiteboard export generation status
GET  /whiteboards/export/task/{taskId}          Download whiteboard export
```